**My understanding is that GovTribe lets Claude search companies, people and category codes too, and that it isn't limited to opportunities and awards. Do I have that right?**

Yes. Among the 24 tools in GovTribe's Claude marketplace listing, `Search_Vendors` searches vendors and `Search_Contacts` searches contacts. Two more deal with files and news: `Search_Government_Files` and `Search_Government_Related_News_Articles`. For category codes there are `Search_Naics_Categories`, which searches NAICS categories, and `Search_Psc_Categories`, which searches PSC categories. These six tools come in addition to GovTribe's searches for federal contracts, federal grants and state and local contracts, all part of an integration for searching U.S. government procurement and spending data from Claude.